From a shell, a developer with an API key in `ANTHROPIC_API_KEY` and a skill identifier in `SKILL_ID` can fetch that skill's versions in one command:

```bash
curl https://api.anthropic.com/v1/skills/$SKILL_ID/versions \
    -H 'anthropic-version: 2026-10-21' \
    -H "Authorization: Bearer $ANTHROPIC_API_KEY"
```

The key travels after the word `Bearer` in the `Authorization` header, and the version header is set to `2026-10-21`. This request reaches the Claude API operation called List Skill Versions, whose route is `GET /v1/skills/{skill_id}/versions`.